In the Claude Academy video "What does AI know about me?", information is shown as something that travels. The video follows what a person shares with an AI through the four places where it can end up. Viewers see that the details they give an AI can land in more than one place.